`test-fixtures/corpus/threads/INC-2029.md` is an incident thread in the anthropics/oncall-kit GitHub repository, the On-Call Kit for putting Claude in a team's incident channel. Its heading reads "INC-2029 — 2026-05-09 (FICTIONAL — test fixture)", so the events and people in it are made up. In the thread, Sam Wu asks at 13:20 whether staging is 3 hours behind main. Dan Kovac finds the staging deploy pipeline "stuck since 10:14, nothing alerted", kicks the stuck step, and later confirms that staging caught up. He notes that the team has no alert on deploy lag for staging.